An open merge request or pull request that the host may merge on its own could land without the changes still in your checkout. Each host has its own switch: auto-merge on GitLab, auto-complete on Azure DevOps, and the merge queue on bitbucket.org. Disable or cancel the first two, or take the pull request out of the queue, then commit your newer work and run `git push <remote> <branch>`. Claude Code's `/ship` command flags this situation with `may land merge request` or `may land pull request`.